Showing an advisor the page behind a CAIS citation takes no new question to CAISey and no new thread. In the Claude for Financial Advisors plugin from Anthropic, Claude reads a `citation_id` from the citation in the document and a `session_id` from the end of the session link for the thread that the citation came from. It then supplies both to the CAIS tool that returns cited pages as images, which is named `render_citation_page`.